Zoom OAuth error 4740 has the message "The token ID is out of the token tolerance range." The OAuth error reference in the Zoom plugin for Claude says it means the maximum number of times a refresh token is allowed to be used has been surpassed. Tolerance errors happen with version 7 tokens; version 8 and later tokens do not use the tolerance mechanism. The guidance is to contact Zoom for assistance with reconfiguring the tolerance range.